A research assistant using Claude Desktop on 3P forwards an error to the university's IT desk. It ends with `If other sessions work and this one keeps failing, start a new session.` The engineer who runs the LLM gateway finds three refused requests for that one message.

The pattern matches Claude Desktop 18.19841.1 or later, where a `400` or `422` with only the gateway's own text can lead to two extra requests if the refused one carried thinking blocks. Both extras go through the gateway. The first is unchanged, and the second has no `thinking` or `redacted_thinking` blocks in its `messages`, which helps the engineer spot it in the logs. A refusal at a later message can lead to two more requests again.

When the gateway refuses every request for one message this way, the user sees the error, which can end with that sentence.